An agent doing real work in external systems needs access to tools and data, and it also needs to know how to use them. Anthropic assigns the first job to the Model Context Protocol (MCP) and the second, the procedural knowledge, to skills, and it treats the two as complements. In its account the most capable agents rely on both, and scaling MCP servers past a handful of connections comes from adding skills.